**Having gone back to the original CA on our MCP tunnel's first host, is the newer CA automatically "unused"?**

It may still be in use. After a Claude Enterprise MCP tunnel returns to its old certificate authority (CA), a proxy might go on serving a certificate from the new CA, and that includes a proxy on an added host.

You have two options. Put the new CA's fingerprint on your list of CAs in use, which keeps an Owner from revoking it. Or first finish going back to the old CA on each host, in which case you don't have to add that fingerprint.

Revoking a CA that an install still uses fails its requests immediately. On a research preview tunnel, follow this only with release 3.0.0 or later.